Nina, an independent financial consultant on a Claude Max plan, relies on chatting with Claude through her workday. Before adding an always-on assistant, she wants to know whether it has an allowance of its own or will draw on the one she already uses.

During the research preview, Claude Duet, Anthropic's proactive agent, shares the plan's usage limits with the rest of Claude. It also uses those limits differently than a typical conversation does. Its background checks count toward the limits, so usage is not confined to the moments when she sends a message. Larger tasks, like building a financial model or a deck, require more model turns and background work. If Nina asks Claude Duet to build a financial model, that work counts against the same plan limits as her ordinary conversations with Claude.